**Q: My migration checklist for the Claude API is "fix whatever throws errors." Enough?**

No, because errors only reveal the legacy settings that get rejected. Thinking configuration shows both outcomes. A dated budget-tokens shape was refused by every current Claude model in a measured migration, which forced a rewrite. The period-correct legacy form, however, runs everywhere and inflates cost instead of crashing. That second outcome is worse, since nothing makes you notice it, and it corrupts the cost comparisons you run afterward. Add a deliberate review to the checklist: compare request parameters with the current API surface, including those that succeed, before recording any measurement you plan to keep.